**Launch-scope sheet: models, setup routes and one exclusion for Enterprise Frontier Safeguards**

Teams drafting the scope of an Enterprise Frontier Safeguards (EFS) launch can copy from this sheet. EFS lets a company's eligible customers use supported Claude models with safety data in a bucket that the company or the customer holds. Offering it to customers is in beta.

**Supported model IDs, by family**

| Family | Version 4 | Version 5 |
| --- | --- | --- |
| Fable | none listed | `claude-fable-5`, `claude-fable-5-1`, `claude-fable-5-2` |
| Opus | `claude-opus-4-5-20251101`, `claude-opus-4-6`, `claude-opus-4-7`, `claude-opus-4-8` | `claude-opus-5`, `claude-opus-5-5`, `claude-opus-5-6` |
| Sonnet | `claude-sonnet-4-6` | `claude-sonnet-5`, `claude-sonnet-5-5`, `claude-sonnet-5-6` |
| Haiku | `claude-haiku-4-5-20251001` | `claude-haiku-5-5` |

That makes sixteen IDs, six from version 4 and ten from version 5. Only `claude-opus-4-5-20251101` and `claude-haiku-4-5-20251001` end in a date.

**Setup route**

- Standard: a one-time organization setup in which you accept the terms, connect your bucket and create your workspaces.
- Amazon Bedrock: a dedicated guide handles applying for EFS and setting it up.
- Claude Models on Google Cloud (Google managed): the Google Cloud setup steps for platforms take the place of the standard steps.

**Exclusion to record in the scope**

The two platforms with their own routes share a limit. EFS is not currently available on Amazon Bedrock or on Claude Models on Google Cloud (Google managed) to a company that has a Business Associate Agreement (BAA) with Anthropic. On Claude Platform, accepting the terms grants EFS access only when the organization doesn't process protected health information (PHI), and having a BAA leaves that rule unchanged.